Rafael, an engineering manager, wants his team to try Claude Fable 5.2 on a hard migration. He has searched Claude Code's options for whatever decides if his company may use that model and has found nothing.

Claude Code is not what decides it. His organization has Zero Data Retention (ZDR) on Claude for Enterprise, under which Claude Code prompts and responses aren't stored after the response is returned, apart from legal and misuse exceptions. Claude Fable 5.2, Fable 5.1 and Fable 5 are Covered Models, and these three require data retention by default. Whether a ZDR organization or workspace can use them is governed by the Covered Models policies rather than by Claude Code. Rafael needs to consult those policies, described at https://support.claude.com/en/articles/15425695-covered-models, to learn where his organization stands.